**I'm new to the Claude Agent SDK. How do I configure a session, and which fields am I required to fill in?**

None of the option fields are required. You configure a session by handing `query()` an options object. Its type is named `Options` in TypeScript and `ClaudeAgentOptions` in Python, and every field on it is optional, so you set only the ones you care about. A Python options object can hold a single field:

```python
from claude_agent_sdk import ClaudeAgentOptions

options = ClaudeAgentOptions(max_turns=8)
```

You then supply it through the `options` argument, as in `query(prompt="Summarize the open TODOs in this repo", options=options)`. In TypeScript, the object goes in the `options` property beside `prompt` in the argument to `query()`.